Each of the twelve engineers on Grace's team has built a separate setup for Claude Code cloud sessions, and builds behave differently from person to person. Grace circulates a wiki page of settings to copy by hand, but the copies drift.

An organization-shared environment solves this. On Team and Enterprise plans, an Owner can create cloud environments that are shared with every member of the organization. They can appear in each member's environment selector, so a team can standardize on one configuration.

Grace holds the Admin role, and she finds she can't open the **Cloud environments** admin page. That's expected: the Admin role has no access to it. The Owner role manages everything on that page, including self-hosted environments. Grace therefore sends her settings to an Owner and asks for a shared environment built from them.